**Tracking caption state and language in the Zoom Video SDK for Web**

An app that follows the status of live transcription in the Zoom Video SDK for Web has two listeners to choose from, and their arguments have different shapes. For a plain on-or-off answer, the handler receives one value, `isEnabled`, from the `caption-enable` event. For the `language` and the `autoCaption` setting, the handler reads fields from a payload object, which comes with the `caption-status` event.

```javascript
client.on('caption-enable', (isEnabled) => {
  console.log(isEnabled ? 'enabled' : 'disabled');
});

client.on('caption-status', (payload) => {
  console.log(payload.language, payload.autoCaption);
});
```